`updated_at_gte`, set to the largest `updated_at` read so far, restricts a later listing of Claude Academy enrollments to what changed. In Python:

```python
enrollments = client.organization.academy.enrollments.list(
    updated_at_gte=last_updated_at,
    order_by="updated_at",
    order="asc",
    limit=1000,
)
```

The field is `UpdatedAt` in C# and Go, `updatedAt()` in Java and `updatedAt` in PHP. Unchanged enrollments may still come back, enrollments that left the list aren't reported, and one might be skipped when its member rejoined or an email address or course title changed. This Admin API endpoint serves Claude Enterprise organizations without HIPAA readiness enabled.